After his company began verifying devices, a firmware engineer named Arjun enrolled his phone. He then went looking for a command to register the workstation where his code actually runs, and found none.

Under Trusted Devices, the machine running Claude Code receives its own credential automatically when the developer signs in to the CLI. Arjun only needs to sign in to Claude Code in the terminal on that workstation and start Remote Control, the feature that connects claude.ai/code and the Claude apps to his local session.

Each browser, phone, or desktop app he connects from still enrolls its own credential. Trusted Devices is off by default and available on Pro, Max, Ultra, Team, and Enterprise plans. When an organization requires it, Remote Control isn't available while `DISABLE_TELEMETRY` or `DO_NOT_TRACK` is set, so he unsets either one.